**Q: Our proposal only partly touches one of our red lines, and there's a good argument it's different. The ai-governance-legal triage skill will weigh that and soften the result, won't it?**

It is told not to. Step 3 of the use-case-triage skill in Anthropic's claude-for-legal repository is the red line check, in which Claude reads the red lines in your practice profile's CLAUDE.md. If the use case triggers one, even partially and even on a charitable reading, Claude is to say so immediately:

> "This use case touches [red line]. Your red lines treat this as an automatic no. If there's something different about this situation, that's a conversation for legal sign-off — not a triage call."

The skill forbids softening red line outcomes. Your argument belongs in the legal sign-off conversation.